**Questions a finance partner asks about risk detection**

A finance partner met with the administrator of a self-hosted Claude Managed Agents server to understand a feature called risk detection, which runs checks that review agent sessions.

**What are we paying for?**
Model calls. Each review that risk detection performs is a call to Claude Haiku 5.5.

**Which vendor charges us?**
The server's inference provider, meaning the provider through which the server reaches the model. Review calls travel through that provider, and it bills us for them.

**Where do I look up the rates?**
The Model pricing page gives the rates for Claude Haiku 5.5 on the Claude API. The bill itself comes from our inference provider.

**How much history does the feature review when it starts?**
Its first check goes back 28 days and reviews the sessions from that period. Later checks run daily and cover only what is new or changed since the check before.

**Can we make it cheaper?**
Yes. An administrator can reduce the number of agents selected for review. If ten agents are selected today and only six need review, the administrator can select those six, and the other four drop out of review.

**How do I find out what a check cost?**
Ask an administrator. The cost of the last completed check is displayed to administrators on the **Risk detection** page, so the effect of a smaller agent selection can be read there after the next check completes.